**Q: Our platform team says we can "bring our own certificates" to an MCP tunnel in Claude Enterprise. What exactly would we be creating?**

At minimum, you create the certificate authority (CA). Creating the server certificate for the tunnel stack's proxy is optional. The tunnel stack is the software you deploy to run the tunnel, and it includes a setup component that can handle certificate work for you.

That leaves two ways to use your own certificates. You can supply only the CA and let the setup component issue and renew the proxy's server certificate. Or you can supply the CA and also issue and renew the server certificate yourself. In both cases an Owner in claude.ai adds the CA that you created.